**Anthropic-schema client tools don't accept running results**

Anthropic-schema client tools on the Claude API include the bash, text editor, memory and computer use tools. A call to any of them can't be async, meaning that the application can't answer it with `status: "running"` and send the output later. An agent that runs slow commands through one of these tools should get a custom tool for those commands. Calls to that custom tool can then be async, provided that the request defines it and the model supports async tools.